**Two things a server-side fallback stream lets you determine**

Streaming with server-side fallback on the Claude API gives an application two pieces of information beyond the text itself. The first is the handover point, the place in the response where another model takes over, which the application can mark. The second is the identity of the model that answered, which the application can find. Claude Platform's example "Streaming a response with server-side fallback" covers both, together with displaying the text as it streams.